**Before discarding a failed Claude Tag API response**

A request keeps failing and you decide to contact support. Keep the body of the failed response, because support messages about the Claude Tag API (in beta, available to Claude Enterprise organizations only) should quote an identifier from it. The field to copy out of the response body is `request_id`.